The `/legal-hold` skill in Anthropic's `litigation-legal` plugin loads three files from `~/.claude/plugins/config/claude-for-legal/litigation-legal/`:

- `matters/_log.yaml` supplies the matter's log row, with its `legal_hold` fields and status.
- `matters/[slug]/matter.md` supplies the counterparty, the facts, and key custodians from `internal_owners`.
- `CLAUDE.md` supplies the hold template pointer, privilege marking and escalation norms.

Here `[slug]` stands for the identifier of the matter being worked on.